One slow-rotating token source can tempt a team to permit repeated exchanges of the same JWT for Claude API tokens. The cost reaches past that workload, since all federation rules attached to the same issuer would stop being protected against replay. For that reason, lifting the default single-use treatment of JWTs that carry a `jti` claim is a last resort. The Workload Identity Federation issuer setting that controls it is `check_jti`.